**Timeline: The Life of a multi-agent-swarm Settings File**

The multi-agent-swarm plugin for Claude Code records an agent's settings in `.claude/multi-agent-swarm.local.md`. The file passes through three stages.

**Stage 1: swarm launch.** The command file `commands/launch-swarm.md` creates the settings file with a heredoc (inline text redirected into a file) in the worktree path. `pr_number` starts as `TBD`, and `enabled` starts as `true`.

```bash
cat > "$WORKTREE_PATH/.claude/multi-agent-swarm.local.md" <<EOF
---
agent_name: $AGENT_NAME
task_number: $TASK_ID
pr_number: TBD
coordinator_session: $COORDINATOR_SESSION
enabled: true
dependencies: [$DEPENDENCIES]
additional_instructions: "$EXTRA_INSTRUCTIONS"
---

# Task: $TASK_DESCRIPTION

$TASK_DETAILS
EOF
```

The lines between the `---` markers are the YAML frontmatter, in which `dependencies` is a list. Everything below them is the markdown body, which carries the task assignment. The sample file's body lists requirements, success criteria and coordination notes.

**Stage 2: the pull request is created.** The real number replaces the placeholder. `sed` writes the edited text to `temp.md`, and `mv` moves that file over the settings file.

```bash
sed "s/^pr_number: .*/pr_number: $PR_NUM/" \
  ".claude/multi-agent-swarm.local.md" > temp.md
mv temp.md ".claude/multi-agent-swarm.local.md"
```

**Stage 3: the agent becomes idle.** The hook script `hooks/agent-stop-notification.sh` tells the coordinator. It exits 0 at once when the settings file is missing, and it exits 0 without a notification when `enabled` is not `true`. Otherwise it builds the message "🤖 Agent ${AGENT_NAME} (Task ${TASK_NUMBER}, PR #${PR_NUMBER}) is idle." and addresses it to the tmux session named in `coordinator_session`. The message is sent only if `tmux has-session -t "$COORDINATOR_SESSION"` succeeds. The script then types it with `tmux send-keys` followed by Enter, waits 0.5 seconds, and sends a second Enter.